`low` effort is the first option to try when Claude Sonnet 5.6 responses need to be fast. If they are still too slow, the second option is prompting the model to think less, which can lower quality, especially on tasks that need reasoning. Only when neither is fast enough should a developer use Claude Sonnet 5.5, or stay on it. Claude Sonnet 5.5 turns thinking off with the `thinking` type `"between_tools"` instead of `"disabled"`.